For a configuration snapshot, an identity engineer named Sanna copies each token issuer's key and token settings into a wiki page by asking colleagues what they once entered. She would prefer to read the settings from her Anthropic organization programmatically.

The Claude API's List Federation Issuers endpoint, `GET /v1/organizations/federation_issuers`, includes these fields on the issuer in its example response:

```json
{
  "check_jti": true,
  "jwks": {
    "type": "discovery",
    "ca_cert_pem": "ca_cert_pem",
    "discovery_base": "discovery_base"
  },
  "jwks_polling_disabled_at": "2019-12-27T18:11:19.117Z",
  "max_jwt_lifetime_seconds": 0
}
```

In that example the `jwks` object has `type` `"discovery"` and nests `ca_cert_pem` and `discovery_base`, while `check_jti`, `max_jwt_lifetime_seconds` and `jwks_polling_disabled_at` sit directly on the issuer. The values are sample data. Sanna needs an `org:admin` OAuth access token, since Admin API keys are not accepted.